A backend engineer has been asked to estimate the plumbing her team would own if it hosted its own AI agent. Pendo's experience before it adopted Claude Managed Agents shows what that work can involve. According to Zain Lakhani, Pendo's Chief AI Officer, the company spent about three months trying different homegrown solutions for its Novus product, and they did not work for Pendo. It was responsible for all the infrastructure around the agent itself. Session management was his example: sessions were stored on disc, and Pendo had to locate them, retrieve them, upload them and re-download them for every interaction. The shared memory layer required the same kind of manual work.